# Worked example: a pulse with Shopify, Gusto and DocuSign

Suppose an owner uses the business-pulse skill from Anthropic's Small Business plugin. Among the optional connectors, the owner has Shopify, Gusto and DocuSign, and lacks Square, TikTok Ads, Ramp, Expensify, RingEx Chat and Zoho Desk.

**Choosing the sections.** The skill includes an optional section of its report, the pulse, only if the connector is available, and omits it entirely otherwise. This pulse therefore has Commerce, Payroll and Signatures. It has no Fulfillment (Square), Ads, Card spend, RingEx Chat or Customer Support section.

**Commerce.** Claude calls `list-orders` and `run-analytics-query` for orders, revenue and the sales trend, setting this 7 days against the prior 7. It also filters `list-orders` to orders still unfulfilled after their promise date, and those orders go on the watch list by name. Had Square been connected, its fulfillment issues would have come from the Square orders API via `make_api_request` and been placed on the watch list in the same way.

**Payroll.** From Gusto, `list_payrolls` / `list_pay_periods` give the date and expected amount of the next payroll run. The skill regards that run as the week's biggest cash commitment.

**Signatures.** Claude calls DocuSign's `getEnvelopes`, filtered to sent status. Suppose two envelopes come back, one unsigned for 2 days and the other for 5 days. The rule flags envelopes unsigned for more than 3 days, so only the second is flagged, and it is named in the pulse.